The Private Equity plugin for Claude includes these skills: `ai-readiness`, `dd-checklist`, `dd-meeting-prep`, `deal-screening`, `deal-sourcing`, and `ic-memo`. In the names, "dd" refers to due diligence and "ic" to the investment committee. The plugin's listing in the Claude marketplace presents them under "What's included", each with a short description of its function.